Attaching a HubSpot call, email, meeting, note or task to a contact uses the numbers 194, 198, 200, 202 and 204 respectively. Linking a line item to a deal uses 20, and the reverse direction uses 19. A quote points to a deal with 64, while a deal points to a quote with 63. These values are built-in association type IDs recorded by the `hubspot` plugin in Anthropic's `claude-tag-plugins` repository. Because a wrong ID silently links the wrong records, doubtful ones should be confirmed from `GET /crm/v4/associations/{from}/{to}/labels`.